# Self-Test: MCP Server Primitives and Discovery

Each item states a claim about the Model Context Protocol (MCP), protocol version `2026-07-28`, followed by a verdict.

**1. "Primitives only describe data that a server shares."**
False. Primitives define what clients and servers can offer each other, which spans both the types of contextual information shared with AI applications and the range of actions that can be performed.

**2. "Servers can expose three core primitives."**
True. They are tools (executable functions), resources (data sources that provide context) and prompts.

**3. "Few-shot examples are a typical resource."**
False. Few-shot examples and system prompts are typical *prompts*: reusable templates that help structure interactions with language models. A client retrieves a prompt with `prompts/get`.

**4. "A client has to know a server's tools in advance."**
False. Clients discover what is available through the `*/list` methods, and this design lets listings be dynamic. A typical sequence is to call `tools/list`, hand the tools to a model, and run whichever ones the model calls with `tools/call`.

**5. "A server has to choose a single primitive type."**
False. A server that provides context about a database can use all three together: query tools, a resource containing the schema, and a prompt whose few-shot examples show how to work with those tools.

**6. "Prompts are executed the way tools are."**
False. Every primitive type has a discovery method, paired with either retrieval or execution. Prompts (`prompts/get`) and resources (`resources/read`) are retrieved, and tools (`tools/call`) are executed. In the database server from item 5, the template and the schema are fetched while the queries are run.